**Three Zoom Account endpoint groups and their granular scopes**

Anthropic's knowledge-work-plugins GitHub repository contains a partner-built Zoom plugin for Claude. Its oauth skill carries a reference file, `skills/oauth/references/granular-scopes.md`, that pairs Zoom API endpoints with the granular OAuth scopes they need. A granular scope is a colon-separated string such as `dashboard:read:chat:admin`, which names an area, an action, a resource and, here, a suffix. The Zoom Account part of the file covers several groups, among them Dashboards, Data Requests and Information Barriers, and these three differ in both their actions and their suffixes.

Dashboards is read-only. Each of its endpoints takes a scope shaped `dashboard:read:<resource>`, listed once with `:admin` and once with `:master`. The file shows no dashboard scope for writing, updating or deleting, and none that lacks a suffix.

Data Requests includes write and delete actions but only one suffix. All of its scopes end in `:admin`, with no `:master` form listed. Creating a data export or deletion request takes `data_request:write:request:admin`, cancelling a data deletion request takes `data_request:delete:request:admin`, and listing the data request history takes `data_request:read:history:admin`.

Information Barriers has all four actions and both suffixes. Its five policy endpoints map as follows, each scope ending in `:admin` or `:master`:

- Create a policy: `information_barrier:write:policy`
- Get a policy by ID: `information_barrier:read:policy`
- List policies: `information_barrier:read:list_policies`
- Update a policy: `information_barrier:update:policy`
- Remove a policy: `information_barrier:delete:policy`